**Q: We already hold a Compliance Access Key. Do Claude Science or Outlook session transcripts need a new key or an extra scope?**

Your existing Compliance Access Key worked, together with the `read:compliance_user_data` scope. On August 26, 2026, the Compliance API's local session endpoints, which cover sessions on users' machines, began returning two more kinds of transcript. Claude Science sessions carried the `product_surface` value `claude_science`. Claude for Microsoft 365 sessions in Excel, PowerPoint, Word, and Outlook carried `product_surface` values beginning with `office_agents`, so match those by prefix rather than by an exact string. The addition was released in beta, for Claude Enterprise organizations.